# How to keep designs and decks through a move

Users of Claude Desktop on third-party (3P) create designs and slide decks with the Design and Slides features. The steps for keeping that work depend on the destination.

## Before a migration to Claude Enterprise

The migration leaves out designs, decks, and the design systems that users added on the computer. A design system is a folder of brand files, such as colors, type, logos, and rules, that Claude follows.

1. Ask each user to review the items listed under **Artifacts** in the sidebar and decide which ones they need.
2. Have the user open each needed item and click **Export** before the move.
3. For a design, choose HTML, PDF, or PNG. **Entire project (.zip)** exports the design's pages, files, and uploads. PowerPoint isn't offered for designs.
4. For a deck, choose PowerPoint, PDF, or HTML. In Claude Desktop 6.28899.2 or later, a slide can also be exported as PNG.
5. Don't plan on Google Slides as a target, because neither designs nor decks can be sent there.

The originals stay on the computer.

## For an import, an export, or a new device

1. Check the version. The automatic import of earlier third-party sessions includes designs and decks in Claude Desktop 7.37095.0 or later. A Claude Desktop export includes them in 18.19841.0 or later.
2. Note which design systems the user added on the computer, since both the automatic import and the export leave them out.
3. Have the user add those design systems again on the new device.